Porting a Claude Models on Google Cloud (Anthropic managed) integration from Python to another language means looking for the client under a different name. Python's `AnthropicGoogleCloud` corresponds to `googlecloud.NewClient()` in Go and `google_cloud::Client` in Rust. Ruby code uses `Anthropic::GoogleCloudClient`, while PHP code uses `Anthropic\GoogleCloud\Client`. For C# the name is `AnthropicGoogleCloudClient`, and for Java it is `GoogleCloudBackend`. The client is in beta.